`ANTHROPIC_API_KEY` is the environment variable that holds an API key for the Claude API. The Anthropic SDK and the `ant` CLI both read it automatically. To use it, for example with Claude Managed Agents (beta), create an API key first and then set the variable:

```bash
export ANTHROPIC_API_KEY="sk-ant-..."
```

This `export` command sets the key for the current shell session.